**Unhide apps when Claude finishes**

**Unhide apps when Claude finishes** is an option in the **Computer use** section of Claude Desktop's settings. It relates to computer use, the feature that lets Claude control the screen, when that feature isn't running in the background. In that case Claude hides your other windows while it works, so it interacts with only the approved app. With the setting on, the hidden windows are restored when Claude finishes. Turning the setting off stops that restoration.